Customers of a moving company ask its chat assistant about packing and scheduling, and half the references shown read "Untitled" or "FAQ". One labeled "Pricing" opens a page about transporting pianos.

These labels come from the required `title` field of `search_result` blocks, which is how the Claude API receives a developer's own citable text. A citation carries the title exactly as the developer supplied it, along with the source. Best practice is a descriptive title that accurately reflects the result's content, formatted consistently from one result to the next.

```json
{
  "type": "search_result",
  "source": "https://example.com/help/pianos",
  "title": "Special Items: Moving a Piano",
  "content": [{ "type": "text", "text": "Book piano moves two weeks ahead." }],
  "citations": { "enabled": true }
}
```

With a pattern like "category: topic" chosen, the developer applies it everywhere, giving titles such as "Packing: Fragile Dishes" and "Scheduling: Changing a Move Date".